**Fifteen minutes of logs from both containers, and zero trace of the request that failed. It's a Claude Enterprise MCP tunnel. Where do I go when there's nothing to read?**

When the logs show nothing for the request, move to the troubleshooting case called "Adding the connector fails, or no tools appear" and do its three checks: organization, certificate, and route.

Before concluding that the logs are empty, make sure you read both of them: `tunnel-client`, which connects to Anthropic, and `mcp-proxy`, which routes requests to your MCP server. On Docker Compose, run these in the install's deployment directory:

```bash
docker compose logs --since 15m tunnel-client
docker compose logs --since 15m mcp-proxy
```

For a research preview tunnel in claude.ai, this procedure applies only on release 3.0.0 or later.